`client.beta().messages()` is the Java form of the beta Messages client, the route that the Anthropic SDK's refusal-fallback middleware covers. When registered, this middleware resends a request that Claude declined (`stop_reason: "refusal"`) to a fallback model, though a streaming request can return the refusal with no resend. The same client is spelled differently per SDK language:

| Language | Beta Messages client |
| --- | --- |
| Java | `client.beta().messages()` |
| PHP | `$client->beta->messages` |
| Go, C# | `client.Beta.Messages` |
| Python, TypeScript | `client.beta.messages` |